A readiness check for customer-paid Claude usage comes down to three questions. Has the developer registered the product with Anthropic as an OAuth app? Does the back end get tokens from an identity provider? Does the customer have a Claude organization that pays Anthropic directly? The first two concern the developer's setup, while the last concerns each customer. Three yes answers cover the prerequisites of Linked billing, a feature of Claude Platform OAuth, which remains a beta service.